A consultancy has drafted one design for a multilingual maintenance-request assistant and hopes to sell it to several property managers. The design relies on Managed Agents. One client is on Microsoft Foundry, another on Amazon Bedrock, and a third on Claude Models on Google Cloud (Google managed).

The design needs revising for all three. Four platforms list the Messages API as the only API for Claude's multilingual support:

- Amazon Bedrock
- Amazon Bedrock (bedrock-runtime)
- Claude Models on Google Cloud (Google managed)
- Microsoft Foundry

On each of the four, the Messages API has the status Available for all models, and multilingual support is always on in that API. The consultancy should base the assistant on Messages API requests for these clients and insert each tenant's chosen language into the system prompt.